**Connecting Claude to outside systems without hand-written schemas**

An engineer who wants Claude to work with an outside service or a data source might expect to write the tool schemas by hand. There is a protocol that links Claude to such services and data while removing that manual schema work. It is called the Model Context Protocol, or MCP, and it is built around servers that offer capabilities and clients that use them.